The `/cold-start-interview` skill in Anthropic's claude-for-legal litigation-legal plugin adds an extra check when the user's role is `firm-associate`. Before writing the practice profile, Claude double-checks that two items were captured: the pivot fact, which is the fact the case turns on, and the seed brief, a prior brief in the firm's house style. The skill calls both "load-bearing" and tells Claude to name either one explicitly if it is missing.